The Runway Dev plugin, found in the Claude marketplace on claude.com, connects to a user's Runway Dev account. Through that connection, the user can inspect the available models and can also inspect task errors. These account features accompany the plugin's other role, which is guidance on integrating video, image and audio generation with the Runway API and official SDKs.